The formal review queue is one of three supervision styles a law school clinic can select in the legal-clinic plugin of Anthropic's claude-for-legal repository. When it is enabled, the `/semester-handoff` skill sends every handoff memo to `/supervisor-review-queue` before the memo is released to the incoming student. The professor then has three options for each memo: approve it, edit it, or return it.